**Q: I've allowed every host I can think of in Claude Code's sandbox, yet `docker`, `terraform` on my Mac, and my database client all still fail. Which tools simply need to run outside it?**

Under Bash sandboxing, running the program unsandboxed is the fix in these cases:

- `docker` commands fail.
- `gh`, `gcloud`, or `terraform` fails TLS verification on macOS.
- `ssh`, `dig`, or a database client reports `Network is unreachable`, `Could not resolve host`, or `Operation not permitted`. Plain `ssh`, `dig`, and most database drivers ignore the sandbox network proxy, so allowing the host doesn't help.

Commands matching a pattern in `sandbox.excludedCommands` can run unsandboxed. Such a command has the same access to files and hosts that you have, so keep each pattern narrow.